Rosa runs a small translation bureau and keeps a text file of house rules that she pastes into Claude whenever a new job arrives. She also has a glossary and a little script that checks terminology, and she wishes the three pieces lived together and came into play by themselves.

A skill in the Claude apps packages exactly this kind of bundle. Skills are directories that hold instructions, scripts, and resources, and Claude loads them dynamically to handle specific tasks. Every skill includes a file named `SKILL.md`, which does two jobs: it defines when the skill should be activated, and it sets out the instructions Claude should follow. In Rosa's case, the house rules and the conditions for using them belong in `SKILL.md`, while the glossary and the checking script sit in the same directory as a resource and a script.